Revoking a certificate authority (CA) on an MCP tunnel in Claude Enterprise takes effect at once: every install that still uses it fails requests until the CA is replaced or an Owner adds it back. That's why only an unused certificate should be revoked, together with an Owner, when a new CA needs a slot. Afterward, rerun setup, or add the cluster or host again if the failed install was removed, and confirm the result with a tool call through the tunnel. The setup log signals this situation with `maximum of 2 non-archived certificates`.